A logistics startup runs agents on Claude Managed Agents under the auto permission policy. Their engineer, Amara, wants to record what the server decided for each individual invocation, and she worries her parser could crash if something unexpected arrives.

The type she needs in the beta API is `BetaManagedAgentsAgentAutoEvaluatedPermission`, the server's per-invocation judgement under the auto permission policy. It has three named variants:

```
BetaManagedAgentsAgentAutoEvaluatedPermissionAllow
BetaManagedAgentsAgentAutoEvaluatedPermissionAsk
BetaManagedAgentsAgentAutoEvaluatedPermissionDeny
```

Two rules shape her code. First, its type always equals the event's top-level `evaluated_permission`, so the two never disagree. Second, it is an open union, meaning clients must tolerate unknown variants. Amara's worry is therefore justified: she adds a default branch after her Allow, Ask and Deny cases so that an unrecognized variant is handled without throwing an error.